**I asked Claude about "page 12" of my PDF and we seem to be talking about different pages. Which number should I give it?**

Use the page number that your PDF viewer displays, not the number printed on the document itself. The two can differ. For example, if a report has a cover and a table of contents before its printed numbering begins, the page printed as 12 might appear as page 16 in the viewer. In that case, ask Claude about page 16. Whenever you point Claude to a specific page of an uploaded PDF, go to that page in your viewer and quote the number it shows.